**Q: One of my Claude batch result lines says it succeeded. Where in that line is the actual output?**

Look in `result.message`. In the Claude API, a Message Batch result with `type: "succeeded"` is a `MessageBatchSucceededResult`, and its `message` field holds the output as a `Message` object. The field sits inside `result`, beside `type`, not at the top level of the line where `custom_id` lives. This Python snippet collects the outputs from a saved results file and skips any line that didn't succeed:

```python
import json

messages = {}
with open("results.jsonl") as f:
    for line in f:
        item = json.loads(line)
        if item["result"]["type"] == "succeeded":
            messages[item["custom_id"]] = item["result"]["message"]
```